The approval step for the merchant agent in Claude for commerce, an open-source blueprint for commerce agents on Claude, happens outside the conversation. A staged change, meaning a write the agent has proposed, applies only once a person approves it. On the Messages API path the person presses a button in the merchant portal. With the Claude Agent SDK it is a confirmation prompt in the console. On Claude Managed Agents it is an always-ask permission policy on the apply tool. An approval typed in chat approves nothing.